**Q: Why would a generated prompt open by telling Claude what job it has? Is there a name for that?**

The practice is called role setting, and it is one of the prompt engineering best practices that templates from the Anthropic Console prompt generator make use of. With role setting, Claude is encouraged to take on the characteristics of an expert at the chosen task. Anthropic's May 20, 2024 announcement of the generator illustrated it with a content moderation template, where the role setting reads:

```
You will be acting as a content moderator to classify chat transcripts as either approved or rejected based on a provided content moderation policy.
```

The expert role in this case is a content moderator, matching the classification task the template was generated for.